Data subject reporting and the syncing of ticket status information into other project tools are two privacy operations tasks that can be automated inside Claude. The automation relies on agentic workflows and comes from DataGrail, a plugin in the Claude marketplace. The claim that this approach turns privacy into a connected, high-impact operational system is made by the plugin's own listing.